**Our MCP server has a prompt for critiquing UI designs, and I'd love to include a screenshot in it. Can I put the PNG's file path in the image data field?**

No, the data field of image content holds the image itself. In the Model Context Protocol (MCP) specification version 2026-07-28, prompt messages carry visual information as image content, which enables multi-modal interactions where visual context matters:

```json
{
  "type": "image",
  "data": "base64-encoded-image-data",
  "mimeType": "image/png"
}
```

Two rules are mandatory: the image data must be base64-encoded, and it must come with a valid MIME type. For your screenshot, base64-encode the PNG, put the result in `data`, and set `mimeType` to `image/png`.